A print shop's file-checking service already has an OAuth helper written for other providers. The developer wants to reuse it so that corporate clients can pay for their own Claude requests, and needs to know which fields say "this approval is about billing" and which client it concerns.

In Linked billing (Claude Platform OAuth beta), your back end POSTs a pushed authorization request to `https://auth.claude.com/v1/oauth/par`. Part of its body in Python:

```python
{
    "response_type": "code",
    "client_id": CLIENT_ID,
    "redirect_uri": "https://app.example.com/claude/billing/callback",
    "scope": "billing:attribution",
    "connection_type": "organization_shared",
    "connection_auth_target": "platform",
    "user_profile_id": user_profile_id,
    "state": state,
}
```

`connection_type` and `connection_auth_target`, with those exact values, mark it as a Linked billing request. `user_profile_id` names the customer through the user profile, the record in your organization that stands for that client. Replace the example `redirect_uri` with your app's registered one. The full request also carries a PKCE code challenge and a client assertion. Parameters can change during the beta.